**Worked example: two Claude Desktop devices that ignore the intended download limit**

An administrator wants users to download only `limited` files from SSH hosts and WSL Code sessions, using Claude Desktop's `remoteFileDownloads` key. Two devices allow more than that.

**Device A: a Mac with a locally applied configuration.** It runs Claude Desktop 5.11492.0 or later with Code enabled, so the key shows under **Code surface** in the in-app configuration window. The user switched it to `all` there, which the window permits.

The administrator deploys a machine-scoped profile holding only app-behavior keys, the category that excludes inference provider and bootstrap keys, with `remoteFileDownloads` set to `limited`. Such a profile outranks the in-app window, and it would equally outrank the Enterprise Admin Console or a bootstrap server. The configuration that the user applied stays in place.

**Device B: a Windows laptop on the Enterprise Admin Console.** The console says `limited`, yet the user downloads large files. The laptop has no machine policy (`HKLM`), and someone wrote `remoteFileDownloads` with `all` into a per-user policy (`HKCU`). Without machine policy, that per-user policy overrides the console, and it would do so even against `none`.

The administrator moves any legitimate `HKCU` settings into `HKLM` and sets `limited` there, after which Claude Desktop applies nothing from `HKCU`.

**Before either deployment**, the administrator confirms that every device runs Claude Desktop 5.1231.0 or later. Earlier Windows and Linux versions can respond to a profile or policy containing this key by turning off other settings, including the inference provider or bootstrap keys.